**Claude Code's answer got chopped off at the output token maximum. Do I lose what it wrote and have to start again?**

No. If Claude wrote some text before the cutoff, that text stays in the conversation. In an interactive Claude Code session, send this reply to ask for the remainder:

```text
continue
```

To avoid hitting the limit in the first place, request the output in smaller pieces so that each reply fits, such as one file or one section per reply. If you need five files generated, for example, ask for them one at a time. When the error message tells you to set `CLAUDE_CODE_MAX_OUTPUT_TOKENS`, that environment variable configures the limit, though its value is capped.